**Q: So with the Anthropic deal, Claude goes into every product HCLSoftware sells?**

No. The plan announced on October 21, 2026 covered select products, not the whole catalog. As part of the Anthropic–HCLTech partnership, HCLSoftware became an Anthropic independent software vendor (ISV) partner. It was to embed Claude in select products across four areas: cybersecurity, automation, business process applications, and application development. Anthropic named the first of those products as HCL BigFix, HCL AppScan, and the Actian AI analyst. Embedding Claude in HCLSoftware products was one of three places where HCLTech was bringing Claude into its business.